Printing the cause of a prompt cache miss on each turn of a Python conversation with the Claude API takes two pieces of state: the growing `messages` list and the last response ID. Either `response.diagnostics` or its `cache_miss_reason` can be `None`, so both are tested before `.type` is read. The feature at work is cache diagnostics, requested through the `diagnostics` parameter of `client.beta.messages.create`.

```python
client = anthropic.Anthropic()

SYSTEM = "You are an AI assistant analyzing a large document. <document>...</document>"
messages = []
prev_id = None

for question in ["List the main topics.", "Expand on the first one."]:
    messages.append({"role": "user", "content": question})
    response = client.beta.messages.create(
        model="claude-opus-5-6",
        max_tokens=1024,
        cache_control={"type": "ephemeral"},
        system=SYSTEM,
        messages=messages,
        diagnostics={"previous_message_id": prev_id},
    )
    diag = response.diagnostics
    if diag is not None and diag.cache_miss_reason is not None:
        print(diag.cache_miss_reason.type)
    messages.append({"role": "assistant", "content": response.content})
    prev_id = response.id
```